**Decision guide: `/audit`, `/doc`, `/fix` or `accessfy-auditor`?**

The Claude marketplace plugin Accessfy Accessibility Checker – WCAG 2.2 offers more than one way to check and repair content. Which one fits depends on the kind of file and on how much of the work you want done in one run. The descriptions here follow the plugin's listing.

**You have a web page or an HTML file and want to know its state.** Choose `/audit`. It scans at AAA level for WCAG 2.2 problems and returns findings along with a score, a gate level, POUR principles and standards.

**You have a document.** Choose `/doc`, which takes a Word (.docx) file or a PDF and checks it for accessibility problems with Accessfy. The command's description mentions repair for Word files, while PDFs are named only for checking.

**You already have a finding and want it corrected in code.** Choose `/fix`. Using the element evidence from the page, it fixes that Accessfy finding in whichever file is open in your editor.

**You have a page and its source code and want the whole cycle.** Choose `accessfy-auditor`, the component that runs a full accessibility check-and-fix loop with Accessfy. The page is checked, the evidence is read, the code is fixed, and the page is checked a second time.